**Q: Analysts keep asking for fresh figures pulled from the web and then crunched into tables and charts. What tool setup on Claude Platform handles both halves?**

Use the research agent pattern, which combines the web search tool with the code execution tool. The two tools split the job. Web search finds the sources, and code execution handles analysis and synthesis: Claude looks up the data, then writes Python to process, tabulate, or visualize it.

The pairing suits questions with two requirements at once, namely up-to-date information and nontrivial computation over that information. A request like "compare this quarter's earnings across the top five cloud providers" has both, since the numbers must be current and the comparison has to be computed from them.